`mcp_servers` is the configuration key that lists connectors (remote MCP servers) for the Claude Office add-ins on a third-party platform. Its value is a JSON array with one entry for each server. Setting it in the add-in manifest gives everyone the same list, while returning it from a bootstrap endpoint varies the list by user. In the manifest URL, the JSON is URL-encoded and goes after `#`.

```json
[
  { "url": "https://mcp.example.com/mcp", "label": "Research" }
]
```